**List Memory Stores on Claude Platform on AWS**

On Claude Platform on AWS, the beta List Memory Stores endpoint lives at `https://aws-external-anthropic.$AWS_REGION.api.aws/v1/memory_stores`. The request is authenticated with AWS SigV4 signing: curl's `--aws-sigv4` option names the region and `aws-external-anthropic`, and `--user` supplies the access key ID and secret access key. Headers carry the session token, workspace ID, version and beta name.

```bash
curl https://aws-external-anthropic.$AWS_REGION.api.aws/v1/memory_stores \
    -H 'anthropic-version: 2026-10-21' \
    -H 'anthropic-beta: agent-memory-2026-07-22' \
    --aws-sigv4 "aws:amz:$AWS_REGION:aws-external-anthropic" \
    --user "$AWS_ACCESS_KEY_ID:$AWS_SECRET_ACCESS_KEY" \
    -H "x-amz-security-token: $AWS_SESSION_TOKEN" \
    -H "anthropic-workspace-id: $ANTHROPIC_AWS_WORKSPACE_ID"
```